An escape-room designer's puzzle generator saves whatever came back once the agent stops, and occasionally the saved puzzle is missing. The developer suspects that the model declined those requests and wants the app to tell a declined turn from a finished one.

In Claude Managed Agents (beta), refusals are detected on the `session.status_idle` event, which the session emits when the agent has nothing more to do. Treat the turn as refused if either `stop_details` or `stop_reason` has the type `refusal`. Java and PHP spell these `stopDetails` and `stopReason`; C# and Go use `StopDetails` and `StopReason`. In a Python event loop:

```python
case "session.status_idle":
    refused = (
        (event.stop_details and event.stop_details.type == "refusal")
        or (event.stop_reason and event.stop_reason.type == "refusal")
    )
```

The check has a limit: a refusal that gives no details can look like an ordinary end of turn. Add refusal handling before updating the agent to a new model.